**Numbers for deciding when to add machines**

A 3D-printing bureau quotes jobs with an agent that runs on its own hardware. The developer wants a script that starts another machine when work backs up. So far it guesses from CPU load, which says nothing about how much is waiting.

Claude Managed Agents (beta) reports on the backlog directly for self-hosted environments, those with `type: "self_hosted"`. WorkQueueStats gives the work queue's depth, its pending items and its workers:

```http
GET /v1/environments/{environment_id}/work/stats
anthropic-beta: managed-agents-2026-04-01
anthropic-version: 2026-10-21
x-api-key: <key>
```

Authentication for this endpoint is by `x-api-key`. The script can read these figures on a timer, compare pending items against the workers, and apply the bureau's own scaling rule. In Python and TypeScript, the method is `client.beta.environments.work.stats`, and the SDK adds the beta header automatically.